A ticket in a survey-builder company's backlog asks what has to be true before the health-data agreement setting can be switched on for its Claude account on AWS, and who can do it.

The setting is HIPAA readiness, which is available on Claude Platform on AWS, the Anthropic-operated Claude API billed through AWS Marketplace. It is enabled through the **HIPAA compliance** card in the Claude Console. Three conditions apply:

- The organization has an active private offer for Claude Platform on AWS.
- The organization has no Zero Data Retention (ZDR) arrangement. One that does needs a separate organization in another AWS account, with its own active private offer.
- The person enabling it is signed in to the Claude Console with the Admin role.

The ticket should also carry a warning: once enabled, the configuration is permanent, and an administrator can't disable it.